**"Grant consent on behalf of a single user" for the remote Microsoft 365 connector**

"Grant consent on behalf of a single user" is the Microsoft procedure that limits write actions on the remote Microsoft 365 connector for Claude Desktop on 3P to specific users. It requires at least the Cloud Application Administrator role. Keep the read scopes approved for the tenant and revoke every tenant-wide write scope first. Then run the procedure per user, with `07c030f6-5743-41b7-ba00-0a6e85f37c17` as the client application, Microsoft Graph as the resource, and the needed write scopes as permissions. Update any grant already on the **User consent** tab, since Microsoft's script creates a new grant and assumes none exists.